After a week of jobs, Tomasz, an electrician, has two kinds of supplier bills. Some are PDF files, and others are pictures he snapped of paper slips at the parts counter. One of the PDFs is really a scan of a printed page. He expects all of them to be read equally well.

The ap-processor skill, which handles bills in Anthropic's Small Business plugin, sets different expectations. An uploaded PDF gives clean text extraction. A scanned PDF is the exception: it is an image, so the skill says to treat it as a photo.

Phone photos of paper yield, in the skill's words, "Whatever the light allowed." Glare, cropping and skew all interfere, and low-confidence fields are the norm for photos rather than the exception. Tomasz's scan therefore belongs with his counter snapshots, not with his clean PDFs.